Behavioral instructions for a Claude persona can travel in the user turn rather than the system prompt. An enterprise chatbot for AcmeTechCo receives three there: "Always reference AcmeTechCo standards or industry best practices", "If unsure, ask for clarification before proceeding" and "Never disclose confidential AcmeTechCo information." Anthropic's AcmeBot role prompting example calls these the rules for interaction and lists them below the `<user_query>` block that holds the end user's text.